**Where in my S3 bucket does Anthropic put test objects for EFS storage, and which role handles them?**

Test objects go under `verify/`, through the IAM role whose name ends in `verify`. In customer-owned storage for Enterprise Frontier Safeguards (EFS, in beta) on Amazon S3, that role writes, reads and deletes test objects and their versions under `verify/`, and lists object versions there. It also reads the bucket's configuration, can list `inventory/`, and can read the inventory report manifests stored under that prefix.

Its permissions on the bucket's KMS key are `kms:GenerateDataKey`, `kms:Decrypt` and `kms:DescribeKey`. None of the other six roles in the setup has `kms:DescribeKey`.